Rashid is writing a small function that turns raw return numbers from Zoom's Windows library into readable log messages for his webinar tool. He needs the range of values and the exact spelling of each name.

The Zoom plugin's Windows Meeting SDK guide in `anthropics/knowledge-work-plugins` lists the global `SDKERR_*` error codes from 0, `SDKERR_SUCCESS`, to 31, `SDKERR_NOT_IN_MEETING`. The low failure codes are:

- Code 1, `SDKERR_NO_IMPL`, means the feature is currently not available.
- Code 2, `SDKERR_WRONG_USEAGE`, means the feature was used incorrectly.
- Code 3, `SDKERR_INVALID_PARAMETER`, means a parameter is wrong.
- Code 4, `SDKERR_MODULE_LOAD_FAILED`, means loading a module failed.
- Code 5, `SDKERR_MEMORY_FAILED`, means no memory was allocated.
- Code 6, `SDKERR_SERVICE_FAILED`, is an internal service error.

Rashid copies `USEAGE` exactly as listed. The guide targets SDK v6.7.2.26830, and error codes differ between versions.